Planning how to upgrade a project after a failure, and not just fix it, is what one checkpoint of the Bio-Research plugin's problem selection workflow tests, along with readiness to see adversity as opportunity. About 2 days of work lead up to it: each likely failure mode is paired with an upgrade opportunity, the family of related projects called the project ensemble is mapped, and crisis response protocols are written. The output is a 2-3 page Adversity Playbook. Anthropic's scientific-problem-selection skill names this Adversity Preparation, Skill 6, which is Phase 7 of the Skill 9 Meta-Framework.